**We already run tlog-tiles tooling for another log. I assume Anthropic's keys need some custom conversion first?**

Not the ECDSA ones. The Access Transparency transparency log (beta, Compliance API) follows C2SP tlog-tiles, the open specification for serving a log as signed checkpoints and tiles. In the response of `GET /v1/compliance/transparency_log/keys`, an entry whose `algorithm` is `ecdsa_p256_sha256` has a `verifier_key` string that any tlog-tiles tooling accepts, provided it supports ECDSA note keys. The Go module `github.com/transparency-dev/formats` is one example. Confirm that your tool has that ECDSA support. This compatibility is about `ecdsa_p256_sha256` entries; `ml_dsa_65` keys use a different type identifier, so skip them if your tool lacks that algorithm.